# True or false: five assumptions about Claude Platform behavior

**"With an `auto` policy on a custom tool, my application can run every call it receives."** False. Claude Managed Agents added permission policies to custom tools on December 9, 2026. Under `auto` the server checks each call, and under `always_ask` you approve each one yourself. Either way, the application runs only the allowed calls. API responses also began showing `always_allow` on custom tools that have no policy, which required updating the `ant` CLI before the next `ant apply`.

**"A paused agent does nothing at all."** False. Pausing, added to self-hosted Claude Managed Agents on December 9, 2026, takes one request that interrupts running sessions and refuses new work until the agent is unpaused. Some work can still continue.

**"A slow tool call on the Messages API can be answered before it finishes."** True with async tools, launched December 9, 2026. Reply with a `tool_result` block whose `status` is `"running"`, and send the result when it is ready. A supporting model keeps working, and it calls the wait tool declared in `tools` when nothing remains to do or say until a result arrives.

**"Async tool support must be hard-coded per model."** False on the Claude API, where the Models API reports `capabilities.async_tools.supported`. The types came with the latest SDK version.

**"A short Compliance API Activity Feed page is the last one."** False. A page can hold fewer than `limit` activities, so continue until `has_more` is `false`. The warning accompanied the December 8, 2026 change, rolled out gradually by parent organization, that gave single-organization keys sign-ins, sign-outs, and parent security setting changes. Parent organization keys returned the same activities as before.